**Q: I'm not a developer, just someone with a business idea I've sat on for years. Has anyone at Replit talked about people like me?**

Michele Catasta, President and Head of AI at Replit, described that group in Anthropic's case study on the company. "I'm approached by people who didn't even feel the permission to create software in their life," he said. "They always had an amazing business idea. Now they're doing that 0 to 1, complete in Replit. This is changing people's lives." The case study says Replit's leadership kept seeing the same pattern: people with business ideas didn't see themselves as software developers and didn't try to learn. Replit's Claude-powered agent was built so such users could describe an application in plain English.